A contractor ports a monitoring script from the TypeScript Claude Agent SDK to the Python one. In TypeScript she read the cache counts as typed properties, and the same dotted access does not carry over to Python.

The two SDKs expose the cache fields differently. TypeScript types `cache_creation_input_tokens` and `cache_read_input_tokens` on the `Usage` object. Python puts them as keys in the `ResultMessage.usage` dict, which is itself optional and may be `None`:

```python
from claude_agent_sdk import query, ResultMessage
import asyncio


async def main():
    async for message in query(prompt="Summarize this project"):
        if isinstance(message, ResultMessage) and message.usage is not None:
            print(message.usage.get("cache_read_input_tokens", 0))
            print(message.usage.get("cache_creation_input_tokens", 0))


asyncio.run(main())
```

The first value counts tokens read from existing cache entries at a reduced rate; the second counts tokens that created new entries at a rate above standard input.